**Q: We run an LLM gateway, and I've been telling developers that they have to add its models to Claude Code by hand with `ANTHROPIC_CUSTOM_MODEL_OPTION`. Is that the only way?**

No. Claude Code can populate the `/model` picker from your gateway's `/v1/models` endpoint when gateway model discovery is on. Turn it on before launching `claude`:

```bash
export CLAUDE_CODE_ENABLE_GATEWAY_MODEL_DISCOVERY=1
```

For LLM gateway deployments, `ANTHROPIC_CUSTOM_MODEL_OPTION`, the variable that adds a single custom entry to the picker, is needed in only two cases: discovery is disabled, or discovery doesn't return the model you want.